`MirrorErrorMessage` is what the Claude Agent SDK for Python emits when a `SessionStore` adapter's `append()` call fails. A `SessionStore` receives a mirrored copy of the session transcript, and `append()` is the method that writes to it. The failure is also logged, but it never blocks the conversation. Since the conversation continues anyway, a production deployment should monitor for `MirrorErrorMessage` so that silent gaps in the mirrored transcript are noticed. This applies to all adapters, including the S3, Redis and Postgres reference implementations.